**Now that group-based Claude Code settings exist on Enterprise, our current setup stays the same until someone actually turns them on, correct? And is the switch one-way?**

Correct on the first point: nothing changes in your organization's Claude Code settings until an Owner or Primary Owner switches to group-based configurations, which give each group of members its own server-managed settings instead of one organization-wide configuration. The switch is not one-way, because an Owner or Primary Owner can switch back afterward. Until one of those two roles makes the change, members keep the settings they have today.